An event planner at a conference company owns a plugin that drafts seating charts, and its files live in a Git repository that syncs updates in. On a busy morning a teammate pushes a fix. The planner opens the plugin, sees the earlier behavior, and wonders whether the sync is broken or whether she will be left without a working tool.

A Claude Platform change dated January 7, 2027 offers an explanation. From that day, Git-synced updates to member-owned plugins could wait for their content scan. During the wait, the member kept the version they already had.

Her plugin meets both conditions: a member owns it, and its updates arrive through Git sync. Seeing the previous version shortly after a push is therefore consistent with an update that is held for its scan. She still has the earlier seating-chart version while the update waits.